Putting the Field monitor agent from Claude Managed Agents on a weekly run involves seven settings, each with its own top-level key. The deployment's label goes in `name`, the agent definition in `agent` and the environment in `environment_id`. Vaults are listed in `vault_ids`, the opening message in `initial_events`, the timetable in `schedule` and the spending cap in `budget`. The quickstart collects all seven in `deployment-weekly-field-digest.yaml`, whose first four keys read:

```yaml
name: Weekly field digest
agent: "./agent.md"
environment_id: "./environment.yaml"
vault_ids: []
```